Linear, the product development system that the Claude Marketplace labels "Powered by Claude," can automate recurring workflows, according to its Marketplace listing. The listing gives the range as running from reviewing incoming issues to preparing weekly updates, and it presents this automation under the heading "Reduce routine coordination."